**One saved job, three places to see it**

Priya, a backend developer, sets up a weekly dependency check from her terminal. Later she is on a borrowed laptop with only a browser and wonders whether she has to set it up again to look at it.

She doesn't. Her job is a Claude Code cloud scheduled task, formerly called a routine: a saved prompt, repositories and connectors that run automatically in the cloud. A task can be created on the web at claude.ai/code/routines, in the Desktop app, or in the CLI with `/schedule`, and a task made in any one of those places shows up in all three. Priya opens claude.ai/code/routines and finds the task she created in the terminal.

Cloud scheduled tasks in Claude Code are in research preview and are available on Pro, Max, Ultra, Team, and Enterprise plans.